`client.beta.sessions.events.stream`, the Python SDK call that opens a session's event stream, gives a connection that a self-hosted Claude Managed Agents server may close once 10 minutes pass with no events. The close can happen while the agent is still working. A plain loop of this shape doesn't reconnect afterward:

```python
with client.beta.sessions.events.stream(session_id) as stream:
    for event in stream:
        print(event.type)
```